Four headings organize the workforce measures that Claude draws on when building HR reports with Anthropic's human-resources plugin from the knowledge-work-plugins repository. Retention holds measures such as average tenure, diversity holds pay equity analysis, engagement holds survey scores, and productivity holds revenue per employee. This four-way grouping of key metrics comes from the plugin's people-report skill.